**Q: A teammate and I both have Claude Code failing to check our org's Remote Control policy, but our error text differs. Same problem?**

It can be, because the wording depends on how Remote Control, the phone and browser link to a local Claude Code session, was started.

Running `/remote-control` or `claude remote-control` shows `Couldn't verify your organization's policy for remote control.` followed by what to do next.

Auto-connect, when a session starts, shows this instead:

```text
couldn't verify your organization's policy — check your network connection and try again
```

That text is prefixed with `Remote Control failed` in the notification and `Remote Control disconnected` in the conversation. The session then leaves Remote Control off. Both forms mean Claude Code couldn't fetch the policy and has no saved copy on the machine.